A reviewer checking variance commentary needs to trace numbers and spot gaps. One example procedure for Claude supports that by tying every figure to its export row, covering any variance over 10% or $10,000, flagging unresolved points as "To confirm," and closing with the assumptions made. Before starting, it asks for three inputs: the cost center, the month, and the export. Nothing gets sent or posted. A team saves this procedure as a Claude skill and runs it by typing `/variance-commentary`.